**Tuning alert rules for a new service**

For the first few days of a new service, Anthropic's CI team has Claude study the data and incoming alerts, then propose extra rules and adjust those that are too broad or too narrow. The practice addresses the difficulty people have in choosing perfect alert rules and thresholds, which is worst when data on traffic patterns is scarce. That difficulty and alert fatigue from vetting every alert were the two earlier detection failure modes identified by Sachin Malhotra in his August 2026 account of the Claude Tag on-call agent.